A few weeks ago, a developer set up an eval for a podcast show-notes generator that calls Claude, using the `/claude-api build-eval` workflow. Asked which per-case measurements to show besides quality, he chose output length and latency and passed on cost. Now his manager wants to see what each case costs, and he fears the data was never captured.

The earlier choice does not block him. The picked metrics are stored as `perf_fields` in `_state.json`, and that selection governs only what is displayed. The eval runner records `model` and `usage` regardless of what was picked, so `cost_usd` can be added later.

His fix is to add `cost_usd` to the picked metrics. Like any picked metric, it then shows as a column in the report (the full viewer) and in hillclimb's status table.